**Where does the prompt caching breakpoint go for an `mcp_toolset`? I never write those tools out one by one.**

On the `mcp_toolset` entry itself. In the Claude API, a breakpoint is the `cache_control` marker that ends the cached prefix, and for ordinary tools it belongs on the last tool of the `tools` array. An MCP toolset expands into several tools whose order you don't control, so you have no way to pick the last one yourself. Add this field to the toolset entry:

```json
"cache_control": { "type": "ephemeral" }
```

The API then applies the breakpoint to the final expanded tool in the set, whichever tool that turns out to be.